The beta header `output-300k-2026-03-24` lifts the output limit on the Message Batches API to 300k tokens for nine Claude models:

- Opus: Claude Opus 5.5, Claude Opus 5, Claude Opus 4.8, Claude Opus 4.7, and Claude Opus 4.6
- Sonnet: Claude Sonnet 5.5, Claude Sonnet 5, and Claude Sonnet 4.6
- Haiku: Claude Haiku 5.5

```text
output-300k-2026-03-24
```

The extended limit is a beta capability of the Message Batches API and is separate from the max output of the synchronous Messages API.